A code reviewer at a podcast production studio is reading a colleague's pull request for a bot that transcribes Zoom interviews. The colleague switched off both camera and sound, reasoning that a bot needs neither. The reviewer suspects that one of those settings is wrong.

The "Transcription Bot (Linux)" guide in the partner-built Zoom plugin for Claude treats the two differently in its Meeting SDK join parameters:

```cpp
params.isVideoOff = true;   // Bot doesn't need video
params.isAudioOff = false;  // Need audio for transcription
params.app_privilege_token = obf_token;  // From Step 1
```

`isVideoOff` is `true` because the bot doesn't need video. `isAudioOff` is `false` because audio is needed for transcription, so the colleague's sound setting differs from the guide's. The third line passes the OBF token, obtained earlier from the Zoom REST API for joining external meetings, in `app_privilege_token`. Here `params` refers to `join_param.param.withoutloginuserJoin`.